# Developer questions: why Claude Code behaves differently under an organization's console

When an organization manages Claude Code in the terminal through the Enterprise Admin Console, fields under **Organization settings > Desktop 3P** explain these behaviors.

**Why does `/model` show only a few models?**
It shows the administrator's **Model list**, and you can choose only from those entries. An entry's **Tier alias** makes it the model used for a tier, as with `--model haiku`.

**Why can't I raise a model's effort further?**
The administrator set **Max effort** on that model's entry, and you can't go above that level.

**Why is the MCP server in my project's settings ignored?**
**Allowed plugin MCP servers** may be filled in. Claude Code then ignores servers in developers' and projects' settings and connects only to remote servers whose URL matches an entry, apart from built-in servers and the computer's managed servers.

**My remote server answered all session. Why doesn't it connect now?**
Its URL may have been added to **Blocked plugin MCP servers**, which covers servers that you add yourself. A server that is already running when it's blocked keeps answering in that session.

**What does `offered by your organization` mean in `/plugin`?**
It marks your organization's **Plugin marketplaces**. Claude Code skips some of them, such as those that need a helper script or set a level for each plugin. The plugin directory (`/plugin directory`) is unavailable, and plugins installed from it don't load.

**Why can't Claude read a file elsewhere on my disk?**
**Block reads outside working directories** keeps Claude's file tools inside the session's working directories. A Bash command that names an outside path makes Claude Code ask first.